A travel-itinerary builder shows "All done" as soon as its agent goes quiet, even when the agent has only paused for a flight lookup or an approval.

Idle doesn't always mean finished in Claude Managed Agents (beta). The TypeScript reference custom tool loop (SDK 1.19.0 or later) ends a turn on `session.status_idle` only when `stop_reason.type` is something other than `requires_action`:

```typescript
switch (event.type) {
  case "session.status_idle":
    done = event.stop_reason.type !== "requires_action";
    if (done) calls.clear();
    break;
  case "session.status_running":
  case "user.message":
  case "user.define_outcome":
    done = false;
    break;
  case "session.status_terminated":
  case "session.deleted":
    calls.clear();
    break;
}
```

`done` is the finished flag and `calls` holds pending tool calls. The flag resets when the session runs again or when a user message or outcome definition appears, which matters when replaying a history with several turns. Pending calls are cleared when a turn finishes and when the session is terminated or deleted.